**Timing and refunds when a Claude Team member no longer needs higher limits**

An organization that takes a member off the higher-limit seat type of its Claude Team plan should not expect money back when it submits the change, since no prorated refund is given then. The switch waits for the next renewal, or the annual renewal date if the plan is annual, and it results in lower usage limits for that person. These terms apply to moving a member from Premium to Standard.